Wen is setting up a staging environment for a Model Context Protocol (MCP) integration and hasn't obtained certificates yet. The plan is to run the sign-in service over plain HTTP and send users back to `http://staging.example.com/callback` for now.

Neither half of that plan is allowed. The MCP authorization specification (version 2026-07-28) says implementations MUST follow OAuth 2.1 Section 1.5, "Communication Security", and names two rules:

1. Every authorization server endpoint MUST be served over HTTPS.
2. Every redirect URI, the address a user returns to after authorizing, MUST either be `localhost` or use HTTPS.

The `localhost` allowance appears only in the rule on redirect URIs. Wen puts the authorization server's endpoints on HTTPS, changes the staging callback to `https://staging.example.com/callback`, and keeps a `localhost` redirect URI for testing on a laptop.